**Q: Our config pins effort to `high`. After moving one Claude tier down, do I leave it pinned there for a fair comparison?**

No. Reset effort to the new tier's own default, not to a hardcoded level, and sweep downward from that point against your eval. Both the default and the supported range of effort levels vary by Claude model, so a setting carried over from the old tier is the wrong starting point.

Before running anything, confirm which parameters and effort levels the target tier accepts. That check includes the `thinking` configuration your existing code sends, which the lower tier may reject.

If the target tier has no `effort` support at all, there is nothing to sweep: evaluate it at its single default only.